**Six assumptions that the browser use tool doesn't honor**

Habits from ordinary tool definitions carry over poorly to the Claude API's browser use tool, a client toolset declared as `browser_toolset_20260801` whose member tools (`read_page`, `screenshot` and others) your application runs. Acting on assumptions 2 to 6 yields `invalid_request_error`.

**1. "Claude will see the error and fix it."** Only execution failures, returned by your application as `is_error: true` results, reach Claude. A malformed request is refused before Claude runs.

**2. "I can force a screenshot with `tool_choice`."** A `tool_choice` of type `tool` may name neither a member nor `browser`.

**3. "Two browsers need two entries with different names."** The entry accepts no `name`, a request holds one such entry, and `browser` is unavailable as a name for any other tool.

**4. "My usual tool options apply."** Client toolsets don't support `strict: true`, `input_examples`, a code execution caller in `allowed_callers`, or the request header `fine-grained-tool-streaming-2025-05-14`, which is a beta header.

**5. "An empty list means nothing happened."** In `browser_state`, the block that reports tabs and downloads, `"state_changes": []` is invalid. Leave out the field or the block. Two changes for one `download_id` in a block, or a field foreign to the entry's `type`, fail too.

**6. "The API shrinks large screenshots."** Toolset images are not downscaled. Resize them to the model's image size limits and to the stricter per-image limit that starts when a request exceeds 20 images, a count that includes screenshots and `zoom` images from earlier results.